In a PHP storefront plugin that writes product descriptions, one function guesses the likely reply length and shrinks the output ceiling for every Claude API call. The author assumed that a generous ceiling reserves capacity and brings rate limit errors sooner.

The function can be deleted. The output tokens per minute (OTPM) limit applies in real time and counts only the tokens that the model actually generates. A higher `max_tokens` value, spelled `maxTokens` in PHP and Java and `MaxTokens` in C# and Go, has no rate limit downside.

Estimation happens on the input side. The input tokens per minute (ITPM) limit is estimated at the beginning of each request, and the estimate is adjusted during the request to match the input tokens really used. The plugin can set `maxTokens` to whatever its longest description needs.